Each key topic in a diligence meeting comes with reference numbers. Claude supplies growth rates and margin profiles for the industry, picks out items in the data room or the confidential information memorandum (CIM) that deserve follow-up, and notes where data sources disagree so that the gap can be clarified. Metrics for comparable companies are added on one condition, that a comps analysis already exists in the session. This is Step 3 of the dd-meeting-prep skill in Anthropic's anthropics/financial-services repository.